Before editing a federation rule to accept a rejected token, confirm whose identity the token carries. In an Idira Secure Workload Access setup for the Claude API, the JWT-SVID's `sub` claim should be the SPIFFE ID of your own workload or of its spiffe-helper, and those two IDs can differ. If it is either one, update `subject_prefix` on the rule to fit it. This resolves the Workload Identity Federation `401` that the Claude Console labels `match_subject_prefix`.